**Troubleshooting: the Compliance API does not return the content you expected**

These entries cover missing or altered content from the chat, file and session endpoints of the Claude Compliance API. Local sessions are those on users' machines, and remote sessions are those in the cloud.

**A chat is listed, but its content is unavailable.**
Check `deleted_at`. When a user deletes a chat in claude.ai, the chat stays in the list with `deleted_at` populated, and the API no longer includes its content.

**The messages endpoint returns 404 for a remote session.**
A deleted remote session produces this response. Unlike deleted chats, deleted remote sessions are not listed.

**Local session transcript requests return 503 Service Unavailable.**
One cause is a customer-managed encryption key that cannot currently be used. In that case the session metadata still shows up in listings, but the transcript content does not come back.

**A PowerPoint attachment comes back as text.**
claude.ai stores some Word, PowerPoint, and PDF uploads as extracted text. For such an attachment, the file content endpoint returns that text, and the original file is not included.

**Older content is gone.**
Content that your organization's retention policy removed can't be returned. The same holds for content hard-deleted through the Compliance API, where deletion is permanent.

**A Claude Code cloud session is missing from the remote session list.**
These sessions run on cloud infrastructure rather than on the user's machine, and they are generally outside the API. The remote session endpoints return one only if it belongs to a project in the new projects experience.